**Rendering nothing when a note has no text**

An interface that prints Claude's status notes during tool use needs a check for missing text, and the correct handling is to display nothing. Choosing a thinking `display` value that normally returns text doesn't remove the need for that check, because no `display` value guarantees a filled block. This rule applies to progress updates, the beta Claude API `thinking` blocks that models such as `claude-sonnet-5-5` and `claude-fable-5-2` place before tool calls.